Overlaps, overflow and misalignment are the sort of real defects a deck's first render usually contains, so the expected loop is short: locate them, correct them, render again just the slides that were edited, and finish. Checking is split into content QA, file QA and visual QA, each marked required. That expectation and procedure come from the `pptx` skill, which Anthropic publishes in its anthropics/skills GitHub repository for Claude's presentation work.